The pact-coverage agent in the Swagger Contract Testing plugin, found in the Claude marketplace, runs Pact consumer coverage. It uses any available code-intelligence or knowledge-graph tool, and the examples given in its description are ripwire, codebase-memory-mcp, repowise, graphify and Aider repo-map. The agent can also work with the plain Read/Grep/Glob tools instead.